An estimator reviewing a geometry estimate in the claude-for-manufacturing plugin may correct a datum or remove an operation from the proposed operation list, and may want that ruling written down. Anthropic's geometry estimate contract provides a place for it among the approval fields. Filling it in is optional, unlike the estimator's name and the timestamp, which are required once the status is no longer `draft`. The field holds a string or null and is called `approval.note`.